**Q: Someone told me changing effort with a system message is exclusive to Anthropic's own API. We're on Google Cloud. Are we out of luck?**

That isn't correct. Per-message effort, the feature that sets a new effort level partway through a conversation, is in beta on both the Anthropic managed and the Google managed versions of Claude Models on Google Cloud.

Beyond the Claude API and Google Cloud, the beta is also offered on Amazon Bedrock, Amazon Bedrock (`bedrock-runtime`), Claude Platform on AWS, and Microsoft Foundry. Each platform supports only select models, and the lists differ. Amazon Bedrock, for instance, covers Claude Fable 5.1, Claude Mythos 5.1 and Claude Opus 5.5. Send `mid-conversation-output-config-2026-07-01` as a beta header, or in the request body's `anthropic_beta` array on `bedrock-runtime`.